`client.beta.organization.spend_limits` in the Anthropic SDKs is one of the endpoint groups for Claude Enterprise organizations, which call it with a scoped key from claude.ai. An early-access preview opens it to some Claude Console organizations too. Those organizations authenticate with their admin credential instead, and can set, read, list and delete spend limits on the organization and on its workspaces.